**Q: Total beginner question. What's the setting called that controls Claude's thinking, and can I copy a value from someone else's example?**

A: On the Claude API, the field that configures thinking is named `thinking`. Be careful about copying, though. How each value of `thinking` is treated is specified model by model, so an example written for one Claude model isn't proof that the value does the same thing on yours. Note which model the example calls and compare it with the model in your own request. Then look up what your model does with that value in Anthropic's thinking configuration reference. That reference also lists display defaults and the limits that apply with thinking, so it's worth reading those while you're there.